A new analytics team at a retail chain has its own workspace, and Tomás, the platform engineer, needs to link it to an existing sign-in rule. The Claude API beta endpoint for this is Add Federation Rule Workspace, which adds a workspace to a workload identity federation (WIF) rule. He sends a `POST` request with the rule's ID in place of `{federation_rule_id}`:

```
POST /v1/organizations/federation_rules/{federation_rule_id}/workspaces
```

The credential matters here. Tomás has an Admin API key on hand, but this endpoint does not accept Admin API keys. The request has to carry an OAuth access token with the `org:admin` scope, which he can get by running `ant auth login --scope org:admin` or from a WIF rule.